Priya administers Claude for a logistics company. She wants Claude in Slack to reach the company's shipment APIs without pasting a long-lived key into Claude's settings, and she is scanning the admin console for the place to set that up.

The feature she needs is federated agent access in Claude Tag. It lets Claude's agent identity, the identity Claude acts under in Slack channels, prove itself to her systems with a short-lived, signed token instead of a stored credential. She finds it as **Federated agent access**, listed under **Claude Tag** in the console's left navigation. That page is where gateways, AWS roles, Google Cloud identities and authorization servers are connected.

There is one exception. The entry is missing for organizations whose compliance configuration excludes federated agent access, so an admin in such an organization won't see it under **Claude Tag** at all.